Two tickets reach a retail company's help desk on the same morning. A merchandiser signed in to Claude Desktop with her personal account and sees "This account is not approved by your enterprise admin". A buyer opened the account menu and finds "Restricted by your admin" on a supplier's organization.

Both messages appear in standard Claude Desktop when other accounts are blocked, for example by the **Block other accounts after a member signs in** switch. The merchandiser's message is about the account: it isn't in an allowed organization, and she can only log out. She can then sign in with her company account. The buyer's message is about the organization in the menu, which isn't allowed. An administrator who wants to permit the supplier's organization under the switch adds its ID to the **Allowed organizations** list.